Which model can a museum's cataloging agent use if it must chat with curators while a lengthy image-matching job runs? The developer works on Claude Models on Google Cloud (Anthropic managed) and currently shows a spinner until the job ends.

The spinner can go with async tools in Claude Managed Agents, a beta feature in which a script waits for the tool's result while the conversation continues. On Google Cloud (Anthropic managed) and on the Claude API, the same 14 models support it:

- Claude Fable 5.2, Fable 5.1, and Fable 5
- Claude Mythos 5.2, Mythos 5.1, and Mythos 5
- Claude Opus 5.6, Opus 5.5, Opus 5, and Opus 4.8
- Claude Sonnet 5.6, Sonnet 5.5, and Sonnet 5
- Claude Haiku 5.5

She picks one and sets `async_tools` to `{"type": "enabled"}` at session creation. Claude Platform on AWS has a shorter list, without the Mythos models.